**How to add Linked billing to a product that already has per-person profiles**

These steps suit an operator whose product creates a Claude Platform user profile for each person and who now wants customers to pay for their own Claude API usage. Linked billing is in beta, and its endpoints, parameters and behavior can change.

1. **Group people by customer.** Find the people who work for the same company. Linking all of their profiles is not possible, because only one profile can link each Claude organization.
2. **Create one more profile per customer.** Anthropic recommends a profile that stands for the customer's organization. This is the profile that the customer approves your app for.
3. **Set the profile type.** There are two types, `application` and `passthrough`. A create request without `access_type` produces an `application` profile. If your organization resells API access, include `"access_type": "passthrough"` when you create the customer's profile.
4. **Start the approval.** Send the pushed authorization request, which comes before you redirect the customer's browser to the approval page. When this request fails, stop there and do not redirect. The person who approves needs the Admin or Billing role in the customer's organization.
5. **Route profile IDs by payer.** Update the code that calls the Claude API:
   - *The customer pays:* send the organization profile's ID, with `bill_to` set to `"user_profile"` in `billing_policy` and the beta header `user-profiles-billing-2026-10-01`.
   - *You pay:* the person's own profile ID can still be sent. Leave `billing_policy` out, or set `bill_to` to `"self"`, which needs the beta header.

The per-person profiles stay useful after the change, since they can continue to identify the requests that you fund.